Annika, a platform engineer at a biotech startup, wrote a Python program that prints usage text above the message box. It imports a shared module through `PYTHONPATH` and reads a variable whose name starts with `ANTHROPIC_`. Both work from her terminal, and both come up empty when Claude Desktop launches the program.

In Claude Desktop on third-party (3P), version 4.4212.0 or later, the status line program named in the `sessionStatusLine` key receives the app's environment variables with several groups removed: `ANTHROPIC_*`, `CLAUDE_*`, `ELECTRON_*`, `GIT_*`, and variables that change which code a program loads, such as `PYTHONPATH` or `LD_LIBRARY_PATH`. Annika folds the shared code into the script and stops depending on the removed variables. For session details, she reads the line of JSON on standard input, which carries the session ID, the model and the session cost when those have values.